**Reversible and irreversible actions in the Padlet connector for Claude**

The Padlet connector, which appears in the Claude marketplace with the tagline "Create and manage padlets", uses OAuth to link a person's own Padlet account to their conversations with Claude. Padlets are Padlet's collaborative boards. The connector's listing divides removals into two kinds.

| | Soft-deletes | Irreversible operations |
|---|---|---|
| What is covered | Deleting posts and sections | Deleting comments, automations, or custom fields; removing collaborators, invitations, or approved domains |
| Recovery | Can be restored with a dedicated restore tool | Cannot be undone |
| Handling | Restorable after the fact | Annotated as destructive so the assistant confirms with the user before proceeding |

Three listed tool names correspond to the irreversible deletions: `delete_comment`, `delete_automations`, and `delete_custom_fields`. They appear in the same tool list as `create_padlet`, `create_posts`, `create_post_connection`, `add_comment_to_post`, `create_padlet_arcade_activity`, and `get_current_user_info`.

The distinction affects two everyday tasks. The connector lets users comment on posts and moderate discussion, and a moderator who deletes a comment cannot get it back, whereas a deleted post can be restored. The connector also manages sharing settings, which means modifying permissions, passwords, collaborators, and email invitations. Within that work, removing a collaborator or an invitation is one of the irreversible operations marked for confirmation with the user.